Managing an organization's webhook endpoints from Rust covers six operations: creating an endpoint, reading one, changing one, listing them, deleting one and regenerating an endpoint's signing secret. All six use paths under `/v1/organizations/webhooks`. The Anthropic Rust SDK names them `create`, `retrieve`, `update`, `list`, `delete` and `regenerate_signing_secret`, and groups them in the beta namespace at `client.beta().organization().webhooks()`.

```rust
// params: WebhookListParams
client.beta().organization().webhooks().list(params).await
```